**Q: I'm new to the MCP Inspector and a bit nervous about the Clear OAuth buttons in the web interface. If I click one by accident, is my login gone right away?**

No. The MCP Inspector web client asks for confirmation before it clears OAuth state. That applies to **Clear OAuth state and disconnect** in the Connection Info panel, the **Clear OAuth** button on a server's card, and the **Clear OAuth** icon beside **Disconnect** in the header.

Read the confirmation, because it says whether the grant (the permission you gave at the authorization server) will be revoked as well. Clearing revokes it unless the server's **Revoke tokens on clear** setting is off.